A team assistant filing project materials notices that each step of a coverage project came back as just the core files, with no recap note or list of what to do next. She asks whether something was left out.

Nothing is missing under the deliverables policy of the initiating-coverage skill, the five-task equity research workflow in Anthropic's anthropics/financial-services repository. It tells Claude: "DELIVER ONLY THE SPECIFIED OUTPUTS. DO NOT CREATE EXTRA DOCUMENTS." Ruled out are completion summaries, executive summaries, quick reference guides, next steps documents, task completion reports and any other "helpful" documentation not explicitly specified. The stated reason is that these extras waste context and are not part of the professional workflow.

Her folder should hold only a research .md (Task 1), an .xlsx model (Task 2), a valuation .md plus added Excel tabs (Task 3), a charts .zip (Task 4) and a .docx report (Task 5).